An engineer at a logistics firm maintains two products: a shipment-tracking assistant that calls the Messages API directly, and a research agent running on Managed Agents. The agent's session usage shows repeated prompt content being reused, and he wonders why the assistant shows nothing similar when he configured neither.

The two products treat prompt caching, the reuse of a previously processed prompt prefix, differently. In Managed Agents it is always on. Cache entries there have a 5-minute lifetime by default, and cache reads and writes appear in the session's usage. The Messages API is opt-in: he must supply `cache_control`, either at the top level of the request or on individual blocks. For the tracking assistant, adding `cache_control={"type": "ephemeral"}` as a top-level argument of `client.messages.create` in the Python SDK opts the request in. The agent needs no such switch.